# Limiting the websites local Claude Code sessions can reach

Ingrid runs network security for a manufacturer and wants the coding agent on developers' machines to talk only to approved sites. For local Claude Code sessions, managed settings offer `sandbox.network.allowedDomains`, a centrally managed list of approved sites. On its own this is a baseline: developers can add their own entries. Setting `allowManagedDomainsOnly` locks it, so only the admin's list counts.

One gap needs separate handling. The domain list covers shell commands, and the WebFetch tool is not governed by it. To restrict WebFetch, Ingrid has to write permission rules for that tool, the deny, ask and allow rules Claude Code checks before acting. Anthropic's enterprise guide to securing coding agents calls out this split directly.